Seeing one user's activity in PagerDuty takes client-side filtering, since no endpoint returns log entries per user. The approach described by the pagerduty-api skill in Anthropic's claude-tag-plugins repository has two steps. First, request the account-wide `GET /log_entries` for the time window of interest. Second, keep only the entries that match the user on `.agent.id`.